An estimator wants to price new work from the hours logged on past jobs. Nobody can tell her whether those hours came from operators clocking in or were filled in from the standard when each job closed.

The custom-connector skill in the Claude for Manufacturing plugin treats that as a question to settle before labour hours are offered as actuals to `quote-build`, another skill in the plugin. Claude must establish whether the hours are measured (clock-in, MES) or are posted standards backflushed on completion, and which system is the source of record.

Until that is confirmed, the hours are mapped with `actuals_confidence` low and this `confidence_reason`:

```
hours basis unconfirmed: measured or backflushed not known
```

The open question does not halt the project. Discovery and mapping go on, with the confirmation named as the prerequisite for using the hours as actuals.